# Development Cases and Fresh Inputs in modernize-verify

The `/code-modernization:modernize-verify` command, part of the Code Modernization plugin for Claude Code, re-checks whether modernized code behaves like the legacy system it replaces. Step 4 of the command draws on two bodies of evidence. In the paths below, `$system` is the system name passed to the command.

The first body is the development cases, meaning the inputs, the legacy outputs and `cases.json`. Claude is instructed never to touch them. It is also told to read any development generator or runner before executing it, since some of them delete their own inputs or outputs. Where `analysis/$system/equivalence/cases.json` exists, Claude re-runs the new side, using the script named in `new.command` when one was recorded, and then compares:

```
python3 "${CLAUDE_PLUGIN_ROOT}/scripts/compare.py" analysis/$system/equivalence/cases.json --out analysis/$system/EQUIVALENCE.json
```

A system with several modules keeps each module's `cases.json` and `fresh-cases.json` in `analysis/$system/equivalence/<module>/`, and `compare.py` runs on each. The `--out` file only feeds the report, because the proof pack, the script-built verdict written at the end, judges the cases files itself.

The second body is the fresh-input check. Claude invents inputs that development never used, and enough of them that at least 10 remain once those the legacy refuses have been left out. They start from the edge cases that the business rules or deltas mention and add boundaries (zero, one either side of a threshold, the largest size), empty and huge values, and unusual order.

Not every fresh input earns a place in the count. An input counts through a non-empty output that differs from every development output. Status lines such as COMPLETED repeat by nature, so they do not count. The fresh cases are compared with:

```
python3 "${CLAUDE_PLUGIN_ROOT}/scripts/compare.py" analysis/$system/equivalence/fresh-cases.json --out analysis/$system/equivalence/FRESH_EQUIVALENCE.json
```